**Where do the session management methods for Claude Managed Agents live in the Python SDK? I have a session and can't find the namespace.**

Look under `client.beta.sessions`; Claude Managed Agents is in beta. `retrieve` fetches one session, including its `.status`. `list` returns sessions page by page. `archive` blocks new events while keeping history, and `delete` removes the session permanently.

```python
retrieved = client.beta.sessions.retrieve(session.id)
print(f"Status: {retrieved.status}")

page = client.beta.sessions.list(limit=1, agent_id=agent.id)

client.beta.sessions.archive(session.id)
client.beta.sessions.delete(session.id)
```

The last two lines are shown together only for reference. Check the status before using either, because a `running` session can't be archived or deleted. Interrupt it with a lone `user.interrupt` event and wait for `idle` first.